**Can a `PermissionDenied` hook in Claude Code overturn a denial or pass a message through stderr?**

No. The denial has already occurred when `PermissionDenied` fires, so Claude Code ignores both the hook's exit code and its stderr. Exiting 2 changes nothing.

What the hook can do is return JSON with `hookSpecificOutput.retry: true`, which tells the model that it may retry. This signals permission to try again and doesn't reverse the denial that already happened. There is also a limit: for no-verdict denials, Claude Code ignores `retry: true`, so the field has no effect in those cases.